**Q: Anthropic's CI on-call agent keeps a log of past incidents. Does anything in that log ever become part of its permanent instructions?**

Yes. In the Claude on-call setup for CI/CD failures that Anthropic engineer Sachin Malhotra described on August 18, 2026, Claude appends each resolved incident to lessons.md, a running markdown log of what happened, the root cause, the fix and the gotcha worth remembering. When the same pattern shows up there enough times, the team promotes it into the investigation skill itself. That skill is the set of markdown instructions that guides Claude's orchestrator and executor agents while they troubleshoot an incident.